**Running a team of agents without overwrites or excess cost**

Two concerns arise when several agents share a task: one agent may overwrite another's work, and delegation adds cost. With Claude Opus 5 coordinating the subagents (the agents that receive delegated work), overwrites are rare, and pairing a writer agent with a verifier agent is effective. Cost is the developer's to manage. Where a workload is sensitive to cost, place a cap on delegation by Claude Opus 5.